"What format will the phones send us, and where does it go next?" asks the engineer who runs servers for a ski resort's trail-conditions app. The app is written in Swift and uses Claude for Foundation Models, the beta package that plugs Claude into Apple's Foundation Models framework on the OS 27 betas. Its `auth:` value is `.proxied`, which points traffic at the resort's own relay.

There is no custom format to translate. What arrives at the relay is a standard Claude Messages API request. The relay has two jobs. First, it attaches a credential on the server side, either a Workload Identity Federation access token or a Developer API key, in this header:

```
Authorization: Bearer <credential>
```

Second, it forwards the request to `https://api.anthropic.com`. Because the credential is added at the relay, the shipped app never contains it.